Someone on Claude Max, Claude Ultra, a premium Team seat, or a premium seat-based Enterprise seat may find partway through the week that included Fable usage has run out. Switching to a different Claude model keeps their work inside the plan's usage limits. Staying on Fable 5.2, Fable 5.1, or Fable 5 is also possible, but it then takes usage credits, the way to pay for usage beyond the plan. The threshold they have hit is the Claude Fable limit, set at 50% of weekly usage limits.